**I've been hunting around the Claude Console for a way to request Enterprise Data Controls and only find Enterprise Frontier Safeguards. Am I missing a form?**

You're looking in the right place, because on Claude Platform the two arrive together. Accepting the EFS and Enterprise Data Controls terms gives your organization Enterprise Frontier Safeguards (EFS, in beta) and Enterprise Data Controls in one step.

If the Programs page in the Claude Console doesn't show Enterprise Frontier Safeguards, apply for it first. After Anthropic confirms that your organization is eligible, an Organization Admin accepts the terms from that Programs page. Accepting gives EFS access only to organizations that don't process protected health information (PHI), and a Business Associate Agreement doesn't change that. With Enterprise Data Controls you can then use a customer-managed key or turn off Anthropic Human Review on Anthropic-managed storage.